Inference hooks use the file frame to put an upload in front of an organization's AI security server, the HTTPS service that answers Anthropic's requests with allow or deny. Anthropic sends it when a member uploads a file that a file check covers, ahead of storing the file or passing it to Claude. One verdict settles that upload. File checks are in beta, and an organization gets file frames only while **Check files** is on. Inference hooks are limited to Claude Enterprise organizations.